Trap 3 in the QuickBooks report traps file of Anthropic's Small Business plugin covers the sales-by-customer summary. For any customer with sub-customers underneath it, QuickBooks returns two rows: a summary row for the parent and a separate total row that carries the same figure. Both show up in the report's own top-customer list. A naive reading ranks that customer twice and overstates every concentration figure derived from the ranking, which matters most where concentration is reported to a board.